**Minimal Python example for getting a slide deck out of Claude?**

Use Anthropic's pre-built `pptx` Agent Skill on the Messages API. A skill is a package of task-specific instructions and files, and it runs through the code execution tool:

```python
response = client.messages.create(
    model="claude-opus-5-6", max_tokens=16000,
    container={"skills": [{"type": "anthropic", "skill_id": "pptx", "version": "latest"}]},
    tools=[{"type": "code_execution_20260521", "name": "code_execution"}],
    messages=[{"role": "user", "content": "Create a 3-slide presentation on X"}],
)
```

This calls Claude Opus 5.6 with no beta header. `container` makes the `pptx` skill available, and `tools` enables code execution. The `.pptx` file is written inside the container, and the response includes a file ID that you download with `client.files.download(file_id)`.